**`An npm plugin source must name a registry package`**

`An npm plugin source must name a registry package` is a Claude Code plugin error. It concerns a plugin whose source is npm, and it states the rule for that kind of source: the source has to name a registry package. When Claude Code prints this message, look at the plugin's npm source and make sure that what it names is a package in a registry.